**Briefing for readers of the Operations Command Center trend data**

The trend panel and week-over-week movers of the Operations Command Center dashboard consume the pulse day record. This handoff contract, version 1, is defined in `shared/contracts/pulse-day-record.md` of the claude-for-manufacturing plugin in the anthropics/claude-plugins-official repository on GitHub. It belongs to chain 3 (morning plant pulse): step 3 of `morning-plant-pulse` emits it, and the following pulse run also reads it back.

*Check completeness first.* A day counts as complete, with `data_complete` true, only if the planning export, the production output export and the downtime export each cover the whole production day. Otherwise `gaps` names each input that was missing, stale or partial; an empty `gaps` list is allowed only on a complete day. A separate flag, `backfilled`, marks records that the first run's back-fill wrote instead of the run for that day.

*Show incomplete days as gaps.* The contract says a day with `data_complete: false` is a gap in the trend and never a zero. A reader that draws it as a low day has converted "we could not see it" into "it was bad." The plugin's `absent-is-not-zero.md` exists to stop that failure.

*Know what the downtime total excludes.* Two required integers count items kept outside it:

- `open_outages` is the number of outages still open when the day ended. Their minutes are null rather than 0 and are not in the total.
- `blocked_safety_unknown` is the number of diagnosis records held out because `safety_flagged` was missing. These records enter no ranking, no total and no price.